**Q: How do I tag Claude for Office traffic so that our LLM gateway can allocate cost? Any headers off limits?**

Return an `inference_headers` object from the bootstrap endpoint, your hosted source of per-user add-in config:

```json
"inference_headers": { "x-application-id": "app123" }
```

The add-in attaches these headers to every request that it sends to `gateway_url` and treats them as opaque pass-through. They are typically accounting tags for cost allocation. The key applies only to gateway deployments, and direct cloud connections ignore it.

Some headers are reserved and get dropped: `Authorization`, `x-api-key`, `Content-Type`, `Host`, `Content-Length`, `User-Agent`, `Cookie`, and any `anthropic-*`, `x-amz-*` or `x-goog-*` header.